Claude Duet, Anthropic's proactive agent for work, was available as an app for iOS, Android, and Mac and on the web when it left research preview. In the December 10, 2026 announcement, Anthropic said it was also working to add the ability to email and message Claude Duet on more of the platforms people use. This was described as work in progress rather than a released feature.